Every morning a data analyst retypes the same background for her coding assistant: where the database lives, what the tables look like, what the company does. Emergent avoids that repetition with a GitHub repo of Claude Code skills, which are reusable instruction files. Mukund Jha, Emergent's co-founder and CEO, said in "The Claude Code guide for startups" (August 20, 2026) that the repo works as a shared knowledge base to quickly bootstrap a Claude Code session.

It holds known Emergent details such as database and data warehouse location, some schema information and overall company context. If the analyst fears such files will go stale, Jha's position is that perfection isn't the goal: "it is ok to live with slightly outdated context files as long as the agent can quickly verify and course correct." The tolerance depends on that ability to verify.